**`tools/list` and `tools/call` in the MCP Inspector CLI**

`tools/list` runs with no companion flags in the MCP Inspector CLI client, and adding `--strict` turns its schema portability check into a gate. `tools/call` requires `--tool-name` and optionally accepts arguments through `--tool-arg` or `--tool-args-json`, which are mutually exclusive. With `--load`, the CLI calls the tool repeatedly for load testing.

```bash
mcp-inspector --cli node build/index.js --method tools/call --tool-name mytool \
  --tool-arg key=value --tool-arg count=1
```